**Our backend is Rust. Did Anthropic leave us out of the SDK lineup?**

*We're picking a stack for a Claude integration, and half the team assumes Rust means hand-rolling every request ourselves.*

Rust is covered, with one condition: Anthropic's Rust SDK is labeled beta, so weigh that status when you choose. The other client SDKs for the Claude API include Python, TypeScript, C#, Go, Java, PHP and Ruby, and none of those seven carries the beta label.

Hand-rolling would also mean rebuilding things the SDKs already ship with. Streaming, retries and error handling are built into Anthropic's client SDKs, so that plumbing arrives with the library instead of landing on your backlog.